The /kb-article skill, which belongs to the customer-support plugin in Anthropic's knowledge-work-plugins repository, covers the upkeep of knowledge base articles as well as their drafting. One of its writing best practices is to maintain articles aggressively. The principle it gives for doing so is that a wrong article is worse than no article.